**Strict tools on the Claude API: how long does my schema stick around?**

Up to 24 hours after it was last used. When a tool definition has `strict: true` (strict tool use), the API compiles the tool's `input_schema` into a grammar and caches the schema temporarily.

Note where the clock starts. The window is measured from the schema's most recent use, not from the first request that included it. A schema your agent sends on many requests through the day can therefore remain cached for up to 24 hours past the final one.

This cache holds tool schemas. It is kept separately from message content, meaning your prompts and Claude's responses, which follow their own retention rules.